How does a Claude API request to Claude Sonnet 5.5 run with thinking off? Two conditions have to hold. Effort must be `high` or lower, and the thinking type must not be `disabled`, since that value produces a 400 on this model. The type that works is `between_tools`:

```json
{"thinking": {"type": "between_tools"}}
```